Turns taken after an on-demand compaction request is sent fall outside the summary and follow the `compaction` block unchanged. In this Claude API beta (header `compact-2026-09-04`), a typical case is Claude's reply to the last summarized `user` message, arriving while the API is still writing the summary. Two `assistant` messages in a row are acceptable because the block is still first. Compaction in the background builds on this.

```json
"messages": [
  {"role": "assistant", "content": [{"type": "compaction", "content": "...", "signature": "..."}]},
  {"role": "assistant", "content": "For Recipe, use title, description, servings."},
  {"role": "user", "content": "Now do the same for Ingredient."}
]
```